The ci-review skill of the Claude Security plugin for Claude Code runs unattended inside the job of the plugin's GitHub Action. What it scans depends on the event. For a pull request it scans the pull request's changes. On any other event, such as a schedule or a manual run, it scans the checked-out branch. In both cases it leaves the report for the job's later steps.